**Q: `sec-default@builtin` or `cc-plugin-sec-default@builtin`: which key?**

Use `cc-plugin-sec-default@builtin`. That is the id the Claude Code CLI builds the `sec-default` plugin in under, and it is the only spelling the plugin reads when it looks up its options in the `pluginConfigs` entry of managed settings. `sec-default` is the built-in mod that protects an organization's policy from plugins a person installs.

The earlier id, `sec-default@builtin`, still counts in one case. When a host starts Claude Code with `--managed-settings`, the CLI also takes a restriction written there under that earlier id. An administrator writing managed settings should key the entry by the current id.